**"Cloud provider or gateway" in Claude for Microsoft 365**

"Cloud provider or gateway" is the option on the sign-in screen of Claude for Microsoft 365, the Claude add-in for Excel, PowerPoint, Word, and Outlook, that connects the add-in through a third-party platform. A user opens one of those apps, launches the add-in, and selects this option. The add-in then offers four connections to choose from: Gateway, Vertex, Bedrock, or Azure. Anyone who doesn't know which of the four applies should contact their IT team for the connection details.